**Claude Science on our Linux cluster says `Package downloads are being blocked by network policy`, but our admins swear the network blocks nothing. Who's right?**

Your admins may well be. Check the terminal running `claude-science serve`, or the output of `claude-science logs`, for a `[sandbox]` line saying `sandboxed commands run without network access`. It means the Claude Science desktop app (now closed, with Claude Science in Claude) started, but its sandbox has no network. The sandbox runs socat only from system folders such as `/usr/bin`, never from conda, pixi, a cluster module or your home folder, even a copy you approved. Code that Claude runs then can't reach the internet, and setup fails with that error. Install socat with your distribution's package command, or ask your system administrator to install it system-wide.